**Q: My eval-driven Claude cost search keeps running model/effort combinations that turn out pricier than my current best. What's going wrong?**

Check whether your cost projections are too optimistic. The model × effort walk probes a cell only if it projects under c*, the cost of the incumbent (the passing configuration to beat). When estimates run low, cells that should have been set aside slip under that bar and get run anyway, which is called under-pruning. The size of the miss can be large: early projections in one measured program ran about 2× optimistic. For that reason, cell costs are never projected from priors alone. Build each estimate from the tier's token prices times a measured token profile that matches the candidate's effort level.